A security control can fail its automatic check and still be rated as passed in the Security posture results of Claude Platform's Compliance API, when an accepted risk is in effect. The reason appears in `status`, and the result derived from it appears in `rating`:

```json
"status": "failed_check_accepted_risk",
"rating": "passed"
```

Both fields belong to every object in the `controls` array, together with `id`, `display_name`, `section`, `setting_name`, `current_value`, `desired_state` and `attestation`.